**Retrospective: an access report that understated a Bundle's reach**

*What happened.* An engineer at a Claude Enterprise organization was asked where a Claude Tag Bundle (a named set of access, here a connector and two repositories) could be used in Slack. Working only with the beta Claude Tag API, she listed the Bundle's targets, which are its channel and workspace attachments. She found two channels and reported narrow use. A colleague later opened claude.ai and found the same Bundle attached through a rule that covers channels by name.

*Why the report was wrong.* Target lists omit attachments to by-name rules and to the Slack defaults, the organization-wide values set in claude.ai. Two targets showed two channel attachments and nothing about the other kinds.

*Further gaps found during the review.*

- The report's workspace table came straight from List Slack Workspaces. The organization has a Slack Enterprise Grid, and one Grid workspace wasn't set up, so it was absent from the response and from the table.
- The report didn't note which channels were shared with another workspace. Sharing changes which Bundles apply in a channel, so matching `slch_` and `slws_` IDs to targets wasn't enough for those channels.

*Changes to the procedure.*

1. Every audit now has a claude.ai step with two named checks: Bundle attachments to anything other than a channel or workspace, and Grid workspaces that aren't set up.
2. Reports state the number of targets as "channel and workspace attachments" and don't infer overall use from it, including when the number is zero.
3. Shared channels are marked, and their Bundle access is reviewed with the sharing taken into account.